**The old tunnel client when a Docker Compose token switch fails**

The old tunnel client is the container already running when you switch a Claude Enterprise MCP tunnel on Docker Compose to a new connect token. The switch starts a second tunnel client next to it. If that second client fails, the old one keeps serving. It has one exposure: on a restart it reads the stored token in `data/connect-token`, and the first step of the switch has already replaced that file's contents with the new token.